For error codes `2013`/`2031`, "Zoom Phone Has Not Been Enabled", the Zoom plugin's phone reference ends its answer pattern with a re-test using two accounts: one known-good licensed admin and one known-good licensed user. This step follows the checks on the token's account, user entitlement and caller permissions. The Zoom plugin is a partner-built Claude plugin in the anthropics/knowledge-work-plugins GitHub repository.